**Q: I've got a huge catalog of tools, and my workflows chain many calls together. I keep mixing up "tool search" and "programmatic tool calling" in the Claude API. Which one helps with what?**

They solve different problems, and you have described both.

The tool search tool is for the large catalog. It lets Claude dynamically discover tools and load them on demand.

Programmatic tool calling is for the chained workflows. It lets Claude call tools from within code execution, which reduces latency and token usage in multi-tool workflows.

In short, tool search concerns finding and loading tools, and programmatic tool calling concerns how they get invoked. Both launched in beta on November 24, 2025, and neither has required a beta header since February 17, 2026.